When a Zoom Contact Center integration uses the user OAuth flow, it needs an OAuth callback URL in its configuration. The place to look for that URL is Zoom Marketplace -> OAuth redirect/allow list. In the environment variable reference for Contact Center that ships with the Zoom plugin (`partner-built/zoom-plugin` in Anthropic's knowledge-work-plugins repository), the `.env` key that stores this callback URL is named `ZOOM_REDIRECT_URI`.